A platform engineer who already keeps her company's Anthropic organization in Terraform needs her configuration to look up an identity that belongs to an automated system and not to any employee. The Anthropic Terraform provider covers this with its `anthropic_service_account` data source. The object it represents is a service account, which the provider's documentation defines as a "Named non-human identity within the caller's organization." Both parts of that definition matter to her: the identity is not a person, and it sits inside the organization of whoever makes the call. She gets the data source by installing the provider with `terraform init` in a configuration that uses `source = "anthropics/anthropic"`, the only official source address. The provider is in public beta, so breaking changes may require updates to her configuration.